Ten minutes before a remote interview, a recruiter hears from a candidate that his webcam shows nothing in the company's interview page, which is built on the Zoom Video SDK for Web. The recruiter needs a few steps that she can read to him over the phone.

The Zoom plugin's Video SDK web reference, in Anthropic's knowledge-work-plugins repository on GitHub, suggests three fixes for a camera or microphone that isn't working:

1. Check the browser's permissions under Settings → Privacy → Camera/Microphone.
2. Close other apps that are using the device.
3. Try a different browser.

The first step answers a denied browser permission, and the second answers a device that another app is using; the reference lists both as causes. It also lists a third cause, that no hardware is available, so she can ask whether his computer has a camera at all.